The new Claude Projects, where Claude runs related work as parallel threads, works on web, desktop, and mobile for eligible organizations. Existing projects stay. Anthropic's changelog entry of November 30, 2026, which announced the beta on Team and Enterprise plans, points to the admin Help Center article for eligibility and setup.